**Q: What can Anthropic's internal Slack analytics agent actually read, and what happens if someone asks about something it can't see?**

As of August 2026, Anthropic scoped Claude Tag's warehouse service account, the identity under which the agent runs queries, to governed data only. It can read the semantic layer's output tables and the curated marts that feed them. Raw event streams, staging schemas and anything in a personal sandbox are off limits. In that deployment, when a question requires data outside the boundary, the agent says so instead of guessing. Anthropic's data team considers this the right user experience as well, because data outside the governed layer hasn't been validated.